**Decimal strings and numbers in Claude API cost rows**

Values such as `"41280.000000"` and `"51600.000000"` arrive as quoted decimal strings in the example response of the Claude API's beta Get Cost By Dimension endpoint (`GET /v1/organizations/analytics/cost`), whereas `128` arrives unquoted as a number. A parser therefore has to convert the strings before doing arithmetic on them. The two strings are `amount` and `list_amount`, the number is `requests`, and all three sit with `currency` inside the row's `cost` object:

```json
"cost": {"amount": "41280.000000", "currency": "USD", "list_amount": "51600.000000", "requests": 128}
```